**A user shared a floor plan image early in the chat. If I have Claude summarize the history, can later turns still look at the picture?**

Not unless you send it again. On-demand compaction on the Claude API (beta header `compact-2026-09-04`) swaps the summarized messages for a `compaction` block, which holds summary text and a signature. Four kinds of content inside those messages are gone after the swap: images, documents, `container_upload` blocks, and fetched URLs.

Before you continue, work out what upcoming turns depend on, then restate or re-upload it. For the floor plan, attach the image again in a new turn after the block, or restate in text the details that are still needed.